**Changelog notes in anthropic-sdk-python**

A changelog note accompanies every user-visible change in the anthropic-sdk-python repository, under the commit rules in its CLAUDE.md contributor guide. Bug fixes are not exempt: the guide says such changes get a note "even when they fix a bug." It gives one example of what counts as user-visible in the Anthropic SDK for Python, which is a different exception type.